The upgrade checklist at a résumé-feedback startup has one step: change the model name and keep the rest of the config. It needs a second step for effort, the `output_config.effort` setting that controls how many tokens Claude spends.

Effort values don't transfer cleanly between models. Claude Sonnet 5.6 calibrates its levels differently from Claude Sonnet 5.5. Claude Opus 5.5 calls for testing several levels on your own tasks, and Claude Opus 5 for a fresh sweep across your evals, instead of reusing an earlier model's value.

Leaving effort unset shifts behavior as well. Such a request runs one level lower on Claude Sonnet 5.6 than on earlier Sonnet models that support effort, and one level lower on Claude Opus 5.5 than on Claude Opus 5 and earlier Opus models: `medium` in place of `high`. The startup should rerun its sample résumés at several levels and set the winner explicitly.